# Design note: how far consensus reaches in the MCP Governance Working Group

Consensus within the Model Context Protocol (MCP) Governance Working Group (WG) carries different weight depending on the subject. Four levels can be distinguished.

**Consensus is final.** Docs on onboarding and mentorship culture and practice are adopted by WG consensus alone, with no further approval step.

**Consensus needs approval.** Revisions to the content of the Code of Conduct, new docs under `docs/community/` that set no policy, and amendments to the WG's own charter all go from WG consensus to Core Maintainer approval. Expanding the group's scope likewise requires Core Maintainer approval, so the WG cannot enlarge its own remit.

The choice of a new Lead belongs at this level. The WG selects by its standard process of lazy consensus, turning to a formal vote if that fails. Because the charter contains the Leadership table, the selection amends the charter, and Core Maintainers ratify it as such.

**Consensus is advice.** When the WG agrees to surface a community concern to Core Maintainers, its input is advisory and non-binding.

**The decision lies elsewhere.** For a page owned outside the group, the WG can put a proposal to the owner, and the owner makes the call. Individual Code of Conduct incidents are out of scope altogether and are handled outside the group.

The Code of Conduct therefore appears at two levels. The WG can reach consensus on new wording and send it for Core Maintainer approval, but it does not handle a report about a particular incident.